An orchestra's librarian asked for a folder copy of everything attached to the season-planning project in claude.ai: scanned scores, a budget spreadsheet, typed program notes. The developer's first draft loops over the list and sends every ID to one download routine.

On Claude Enterprise, List project attachments in the Claude Compliance API returns entries of two shapes, and each shape has its own content endpoint. The loop must branch on each entry's `type` field:

| `type` | Holds | Fetch with |
| --- | --- | --- |
| `project_file` | An upload such as a PDF, image or spreadsheet | Download file content |
| `project_doc` | A plain-text document | Get project document content |

The scans and the spreadsheet go through the first row, and plain-text notes go through the second. Both reads use a Compliance Access Key with the `read:compliance_user_data` scope.